**Moving between design and code with Claude**

Work can travel between design and code in either direction, according to Anthropic's changelog of June 17, 2026. When a design is complete in Claude Design, which was in beta at the time, the user can hand it over to Claude Code. When the user is already inside a Claude Code session and wants to begin from there, the command to use is:

```
/design
```